# Timeline of a model update, from trigger to output

This sequence traces one pass through the six-step workflow of the model-update skill in Anthropic's anthropics/financial-services repository, with the most detail on the first three steps.

**Step 1, Identify What Changed.** Claude determines what set off the update. It may be an earnings release with new quarterly actuals, a guidance change in which the company updated its forward outlook, or an estimate revision in which the analyst changes assumptions on new data. It may instead be a macro update, meaning that interest rates, FX or commodity prices moved. The fifth possibility is an event-driven change such as M&A, restructuring, a new product or a management change.

**Step 2, Plug New Data.** Reported figures enter the model. The balance sheet and cash flow updates cover cash and debt balances, working capital changes, actual capex against the estimate, and share count as altered by buybacks or dilution.

**Step 3, Revise Forward Estimates.** Old and new estimates for revenue, EBITDA and EPS are laid side by side with the change, for the current fiscal year and for the next fiscal year. Claude states which assumptions are changing and why, giving the revenue growth rate and the margin assumption in old → new form with a reason. Restructuring charges, one-time gains and other new items are listed as well.

**Step 4, Valuation Impact.** Valuation is recalculated on the updated estimates.

**Step 5, Summary & Action.** The change is summarized, and the rating and price target are addressed.

**Step 6, Output.** The deliverables are produced.